Halfway through porting a Python library, a contractor found that the original wrote a newline inside an inline table, producing invalid output. Should he fix it or copy it?

Amendment 1 of the run1-toml difference report, in Anthropic's code-migration-kit-with-claude-code repository, proposed an answer for its toml 0.10.2 port to TypeScript. It suggested adding to rulebook section S0, which sets the "translating, not improving" posture, that defective original behavior, whether malformed output or a crash, be reproduced bug-for-bug. The spot would be marked with a third greppable marker alongside TODO and PERF:

```
BUG(port): <repro>
```

Parity scenarios, which compare the port's behavior with the original, would assert the defective output. Fixes would ship only in a flagged post-parity patch. The report reasoned that an early correction makes scenarios diff in ways indistinguishable from translation errors.